`GET /v1/organizations/analytics/users` is the List User Activity endpoint of the Claude API, documented under Users in the organization analytics part of the API reference. A call to it returns activity broken down by individual user, and the activity covers one given day. The results are paginated with a cursor.

```
GET /v1/organizations/analytics/users
```